Whether a person gets chat and Claude Cowork merged together depends on the plan. On a Team or Enterprise plan, the combined version appears where **Chat and Cowork unified** is turned on. Pro, Max, and Ultra subscribers receive it through a rollout that is under way. This merged version of chat and Cowork is called the new Claude experience.